A `tool_result` image returned to Claude's computer use or browser use toolset is checked against the model's image limits and is not resized for you. This covers screenshots and zoom images alike. If one exceeds the limits, the Claude API rejects it with a validation error. Ordinary oversized images get different treatment: by default they are scaled down automatically, up to the API's request limits. Shrink tool images in your application before returning them.